**Reconciliation in the Fund Admin Plugin for Claude**

Fund Admin is a plugin listed in the Claude plugin marketplace at claude.com/marketplace/plugins/fund-admin. It supplies skills for fund administration and finance ops, covering general ledger (GL) reconciliation, break tracing, accruals, roll-forwards, variance commentary and net asset value (NAV) tie-out. The plugin contains six skills: `accrual-schedule`, `break-trace`, `gl-recon`, `nav-tieout`, `roll-forward` and `variance-commentary`. Two of them deal with reconciliation breaks, the points at which two sets of records fail to agree.

The first, `gl-recon`, finds breaks. It reconciles the general ledger to the subledger for a trade date or for a period, and it does the matching at either the position level or the transaction level. Breaks are surfaced, and each one is classified by its likely cause. The skill is meant for daily or month-end reconciliation.

The second, `break-trace`, explains a break. Its job is to root-cause a reconciliation break to its source transaction or posting. Starting at the break row, it follows the audit trail back to the originating entry on each side, and it then states what differs and why.

The two skills differ in scope and in depth. With `gl-recon` the unit of work is a whole trade date or period, and the result is a set of breaks sorted by likely cause. With `break-trace` the unit of work is one break, and the result is an explanation tied to the entries where the difference began.